The `result` object is nested inside each entry of `runs[]` in `benchmark.json`, the Benchmark mode output of skill-creator (Anthropic's claude-plugins-official GitHub repository). Its documented fields are `pass_rate`, `passed`, `total`, `time_seconds`, `tokens` and `errors`. The example in skill-creator's schemas reference carries two further fields, `failed` and `tool_calls`.

```json
"result": {
  "pass_rate": 0.85,
  "passed": 6,
  "failed": 1,
  "total": 7,
  "time_seconds": 42.5,
  "tokens": 3800,
  "tool_calls": 18,
  "errors": 0
}
```